Diego is writing a server that gives Claude Code access to his company's report templates. Each time the server adds a template, he quits and restarts his terminal session out of habit, and he wonders whether his nightly scripted runs need similar care.

The restart is unnecessary if the server announces its changes. A Model Context Protocol (MCP) server can change the tools, prompts, or resources it offers while connected, and send a `list_changed` notification. In an interactive terminal session, Claude Code responds by fetching the updated list from that server, with no reconnect needed.

Scripted runs behave differently. In non-interactive mode with the `-p` flag, and in the Agent SDK, these notifications refresh only the tool list. A new tool reaches Diego's nightly `claude -p` job this way, but a changed prompt or resource list is not refreshed there.